**What controls whether I see "EFS eligible"?**

*Short one. Claude Console, no **EFS eligible** control for me. Permissions, or something at the org level?*

It can be either, so check both. For a platform that offers Enterprise Frontier Safeguards (EFS) to its customers, a missing **EFS eligible** control in the Claude Console calls for two checks:

- **Your role:** you need the Organization Admin role.
- **Your organization:** it must have accepted the EFS terms.

An Organization Admin whose organization hasn't accepted the terms still has one condition to meet, and so does a user without that role in an organization that has accepted them. If both are true and the control still doesn't appear, ask your Anthropic account team.